**Q: We budgeted for Claude Code assuming one task would burn about as many tokens as a chat exchange. Fair assumption?**

No. According to Anthropic's article "Manage costs and demonstrate ROI for Claude Code on Google Cloud" (October 27, 2026), an agentic tool like Claude Code spends more tokens per task than chat does. Chat is a Q&A conversation. Claude Code does multistep work: it reads files, runs tools and reasons across a whole task. Claude on Google Cloud has consumption-based pricing, and token consumption scales with task complexity and conversation length, so the extra tokens from that multistep work show up in the bill.